Configuration changes in Claude Tag, such as a new connection, plugin, skill, repository grant, or custom instruction added by an admin, are not announced to a Slack thread that was already running. A new thread, in contrast, starts from the current configuration of its scope, the level at which identity and access are set. After changing a scope, start a fresh thread to see the change. A connector added mid-thread does work in the running thread, because connectors are enforced on each request, but Claude has to be asked to use the service by name.